Repository skill discovery in Claude Managed Agents gives the agent three pieces of information about each skill found in a mounted GitHub repository: its name, its description and its path in the sandbox. The fuller content comes later. Once a task matches a skill, the agent reads that skill's `SKILL.md` file along with any scripts or resources the skill ships. Discovery happens at session start, over the repository's root `.claude/skills` directory, in cloud sandboxes only.